Tomás is an IT administrator who wants a dashboard showing which exports have been asked for on the company's Zoom account, with a way to fetch the finished files. The dashboard only has to look and download. It never files a new request.

The classic OAuth scopes reference in the partner-built Zoom plugin (anthropics/knowledge-work-plugins) points to `data_request:read:admin`, listed under Zoom Account. This scope, a permission that an app requests, "Allows viewing and downloading data request information". Its three associated APIs match his screens:

- List data request history, for the table of past requests
- List downloadable files for export data request, for the files behind one export
- Get download link for data access request file, for the download button

Creating or cancelling requests is not on that list. Those APIs belong to `data_request:write:admin`.